Before choosing where to buy Claude access, the lead engineer of a public-library events app wants to know whether the choice will lock her out of one thing: an agent that runs code in its own container to assemble the monthly calendar.

That capability is the cloud sandbox in Claude Managed Agents, an isolated Linux container created fresh for each session. It can be used from three platforms:

| Platform | Status |
| --- | --- |
| Claude API | Beta |
| Claude Platform on AWS | Beta |
| Claude Models on Google Cloud (Anthropic managed) | Beta |

Any of the three gives her access, and none offers a version that is out of beta. The Google Cloud entry refers specifically to the Anthropic managed offering. Cloud sandboxes require the beta header `managed-agents-2026-04-01`, so her calendar agent needs that value on the platform she picks.